**Where does Claude Code save my choice when I approve one project MCP server in the dialog?**

It goes in `.claude/settings.local.json`, the local settings file. Approving a server from a project's `.mcp.json` file in the approval dialog makes Claude Code write the `enabledMcpjsonServers` key there. That key is an array of server names that Claude Code connects without asking. An approval of a server named `github` corresponds to this:

```json
{
  "enabledMcpjsonServers": ["github"]
}
```

The dialog's other choices use the same file with different keys. Approving all servers writes `enableAllProjectMcpServers`, and rejecting a server writes `disabledMcpjsonServers`, which takes precedence over both kinds of approval.